**The `/v1/files` path in the Claude Files API**

`/v1/files` is the path behind two operations in the Claude Files API, and the HTTP method decides which one runs. A POST request to it uploads a file. A GET request to it lists files.

```
POST /v1/files   Upload File
GET  /v1/files   List Files
```

Neither operation takes a file ID in its path.